Microsoft Foundry and the Claude API share a stable rating with five other platforms for one Claude batch workflow. Those five are Claude Platform on AWS, Amazon Bedrock, Amazon Bedrock (bedrock-runtime), and Claude Models on Google Cloud in both its Google managed and Anthropic managed forms. The workflow finds requests that a safety classifier declined in an ended Message Batch and sends them to another model in a second batch. Anthropic calls it retrying refused batch requests.